**A grep session: hunting silent invalidators in a Claude API codebase**

A silent invalidator is code that alters the start of a prompt between requests, so Claude prompt caching, which matches prefix bytes exactly, finds nothing to reuse. Text search locates most of them. This session covers a repository with Python and JavaScript prompt builders.

```bash
grep -rnE 'datetime\.now\(|Date\.now\(|time\.time\(' prompts/
grep -rnE 'uuid4\(|crypto\.randomUUID\(|request_id' prompts/
grep -rn  'json\.dumps(' prompts/ | grep -v 'sort_keys=True'
grep -rnE 'system \+=|system = f"' prompts/
```

**Searches one and two** look for clocks and unique IDs. A timestamp in the system prompt, or a UUID or request ID early in the content, makes every request's prefix new. *Hit:* `Date.now()` in a header line.

**Search three** looks for unstable serialization. `json.dumps(d)` without `sort_keys=True` can turn the same data into different bytes. Iterating a `set` has the same effect and is harder to grep for, so read the loops by eye. *Hit:* `json.dumps(catalog)`.

**Search four** looks for per-user and per-flag variation. An f-string that inserts a user or session ID gives each user a private prefix, and lines such as `if flag: system += ...` produce one prefix for every combination of flags. *Hit:* `system = f"Helping user {user_id}. " + RULES`.

A match matters only if it feeds the prompt prefix; a timestamp in a log line is harmless. For real hits, choose by whether the content is needed:

| Hit | Needed? | Action |
|---|---|---|
| header timestamp | no | delete it |
| catalog JSON | yes | make it deterministic with `sort_keys=True` |
| user ID | yes | move it after the last `cache_control` breakpoint |